`test_scheduled_digest.py` holds the tests for the scheduled digest in Anthropic's commerce-agents GitHub repository, the headless merchant digest that `run_morning_digest.py` produces on the Messages API runtime. Its full path is `merchant-agent/runtime-messages-api/tests/test_scheduled_digest.py`. The file runs `run_digest`, and the client it runs against is `commerce_common.testing.FakeClient`.